`runner_pool_restricted` and `claude_tag_credentials_not_enabled` share a remedy: an organization owner has to do the task in claude.ai. Both codes come from the Claude Tag API (beta, Claude Enterprise organizations only). The first has status `400` and appears when a request would put a channel or workspace on a restricted runner pool or take it off one. The second has status `403` and appears when you try to delete a credential of a Claude Tag Bundle while your organization can't use the credential endpoints.